Google Cloud Storage for the bucket and Google Cloud KMS for customer-managed encryption keys: those two Google services are what an organization works with when it sets up Enterprise Frontier Safeguards, which is in beta, on Claude Models on Google Cloud (Anthropic managed). Amazon S3 is not the bucket provider for that platform, although it is supported on Claude Platform and Claude Platform on AWS.